**Marking worked last month with this `elst_` ID. Today the same call gives 400. What changed?**

A likely cause is that Anthropic retired that version of the eligibility list. Marking an end customer as eligible for zero data retention (ZDR) with a retired version's ID returns `400`. Match the customer against the newest version and mark them with its ID.

If that isn't it, the user profile update (`POST /v1/user_profiles/{id}` on the Claude API) has other `400` causes:

- The `platform-efs-attestation-2026-11-05` beta header is missing.
- The `elst_` ID isn't a published version.
- Your organization doesn't have access to the list.
- You sent `{"type": "policy"}`, but your organization has to name a list version.